**Renaming an RBAC Group through the Claude API**

To give an RBAC Group a new name programmatically, first check where the group came from. If an identity provider provisioned it, its source type is `"scim"` and the API does not allow modifying it. For other groups, the rename is a request to `POST /v1/organizations/rbac_groups/{rbac_group_id}`, which Anthropic's beta Organization reference calls Update RBAC Group.